math-proof is a plugin for Claude Code from Anthropic, listed in the `claude-plugins-official` marketplace and released under the Apache-2.0 license. It supplies two skills aimed at hard, research-level mathematics problems, invoked as `/math-proof:solo` and `/math-proof:siege`. Both accept a single problem stated in full, store everything they write in a run folder, turn off Claude Code's web tools for the duration of the run, and finish by producing a self-contained `proof.md`.